An invoice-processing tool makes the model call its `record_invoice` function on every request, so that each reply arrives as a function call. The developer did this by requiring that one tool by name. On Claude Sonnet 5.6, the setup can get a 400 error from the Messages API.

The setting involved is tool choice, which governs whether the model calls a tool. Requiring a call is known as forced tool use, and it corresponds to the values `any` and `tool`. Claude Sonnet 5.6 accepts only the other two values, `auto` and `none`, and a request with `any` or `tool` can return a 400 error.

For the move to `claude-sonnet-5-6`, the developer removes `tool`, checks other requests for `any`, and sends `auto` where the function should remain available. The requirement that forcing used to meet needs an alternative to forced tool use.